Anthropic's guide "The AI investment firm" states a three-part outcome for the back office (engineering, data, and security) of working with Claude. Engineering teams build more. Junior engineers start from the house standard. The security team can inspect the controls around Claude. The guide gives this outcome at the close of its back-office chapter.